**Claude Code warning: "has a wildcard before the rest of the command"**

"Has a wildcard before the rest of the command" is a configuration warning in Claude Code v2.1.246 and later. It flags a `Bash` allow rule in which a `*` sits ahead of a later word that determines which command the rule covers. Two rules of that shape:

```text
Bash(git * main)
Bash(git -C * status *)
```

Claude Code looks for such rules in your settings files, in managed settings, and in the values given to the `--allowedTools` and `--settings` flags.